**Getting numbers on an overallocated team**

When a team feels overallocated and someone needs actual numbers, or when quarterly planning is approaching, the task is resource capacity planning. That means analyzing the workload and forecasting utilization. In the Claude plugin marketplace, the Operations plugin covers both of these situations with one of its included skills, which is named `capacity-plan`.